**I thought I could branch a conversation by continuing twice from the same response ID, but I got `thread_already_continued`. Why?**

Message Threads, a beta feature of the Claude Messages API, doesn't branch that way. A thread is append-only, and each response `id` can be continued once. A second continue from a used `id` returns a 400 with `error_code` `thread_already_continued`.

Set `previous_message_id` to the latest response `id` and send the request again:

```json
"thread": {"type": "continue", "previous_message_id": "<latest response id>"}
```

If you never received that latest response, perhaps because a stream dropped, you should replay. Send the full conversation from your own copy in a new request with `"thread": {"type": "create"}`. Both kinds of request need the `message-threads-2026-08-12` beta header.